**Why some artifacts are absent from a Claude export**

An artifact made in a Claude chat before September 16, 2026 is called a legacy artifact, and it won't show up among the exported artifacts; its text can usually be found in the chat where it was made. Deleted artifacts are missing too. Those that do appear are represented by links, possibly with title, description, type, dates, view counts, and the number of people they are shared with. Together these entries form the data export's artifact list.